Catering quotes are long and mostly routine, so Ines wants a cheap model to write them and a smarter one to help plan the menu. She has both model IDs but has guessed wrong about which goes where: the smart one sits at the top of the request, the cheap one inside the tool.

With the Claude API advisor tool (beta), the order is the reverse. The top-level `model` is the executor, the faster and lower-cost model. The `model` inside the tool definition is the higher-intelligence advisor. The relevant fields:

```json
{
  "model": "claude-haiku-5-5",
  "tools": [
    {"type": "advisor_20260301", "name": "advisor", "model": "claude-opus-5-6"}
  ]
}
```

Here Claude Haiku 5.5 executes and Claude Opus 5.6 advises. Claude Opus 5.6 requires data retention, so an organization that doesn't meet that requirement gets `400 invalid_request_error` and should name `claude-opus-5-5` instead.